A ticketing platform's help bot on the Claude API hits its input-token rate limit in bursts. Each rush follows a quiet spell of about 20 minutes, and every request carries the same lengthy venue policy text. The developer has started queueing customers to stay under the cap.

Prompt caching can relieve the limit as well as the bill. On the Claude API, cache reads, meaning input served from a stored prefix, do not count toward input-token rate limits on most models. Haiku 3.5 is the documented exception.

If the policy text is still cached when the rush begins, those tokens are read without consuming the limit, raising effective throughput. Keeping the entry alive across a 20-minute gap generally means the 1-hour lifetime, `"cache_control": {"type": "ephemeral", "ttl": "1h"}`. On Claude Fable 5.2, Fable 5.1 and their Mythos counterparts, a `max_tokens: 0` keep-alive request is usually cheaper.